**I said "yes please" in Claude Code's tap voice mode, tapped Space again, and it just sat there. Longer prompts send fine. Bug?**

That is intended. In the tap mode of Claude Code's voice dictation, the second tap always inserts the transcript into the prompt, but automatic submission depends on length. A transcript of three words or more is sent for you. Anything shorter, like your two-word "yes please", is inserted and left unsent. The threshold exists so that an accidental tap can't fire off a stray word to Claude.

If you dictate in Japanese, the same rule applies, and Claude Code counts the individual words in the Japanese transcript against the three-word minimum. Shell mode is an exception on Claude Code v2.1.333 or later: there the transcript waits for `Enter` whatever its length.